**Reading my agents with Terraform, where do I see whether an MCP server's tools are on by default?**

Look at `items.tools.mcp_toolset.default_config` in the `anthropic_beta_agents` data source of the Anthropic Terraform provider (`anthropics/anthropic`), a public beta provider that manages Claude Managed Agents resources as code. That attribute holds the resolved default configuration for all tools from an MCP server. It carries two read-only attributes: `enabled`, a Boolean, and `permission_policy`, the permission policy for tool execution. Because both are read-only, you read them from the agents that the data source returns and do not set them there. The same `mcp_toolset` object also exposes `mcp_server_name` and a `configs` list. As beta software, the provider may have breaking changes that require updates to your configuration.